A shared daily cap of 15,000 requests on Pro and 30,000 on Business+ covers Heavy and Resource-Intensive calls together on the Zoom Phone API. Moving from Pro to Business+, the group of Business, Education, Enterprise and Partners plans, doubles each rate: Light goes from 20 to 40 per second, Medium from 10 to 20 per second, Heavy from 5 to 10 per second and Resource-Intensive from 5 to 10 per minute. The Zoom plugin for Claude gives these Zoom Phone limits in its rate limiting guide.